**Briefing for a budget owner: what paused conversations cost on Claude Sonnet 5.5 and Claude Opus 5.5**

Prompt caching lowers the price of context that an application resends to Claude on each turn. Cached entries expire after 5 minutes by default, so a person who steps away can trigger a full-price rewrite. Engineering has three options: keep the default, buy the 1-hour duration, or send keep-alive requests, which are small repeat calls that renew the 5-minute entry.

*Is quality at stake?* Anthropic ran a small agent that triages bug reports, adding pauses ahead of some turns to mimic a human's delay. At every setting measured, accuracy moved no more than it does between repeated runs.

*When does the plain default stop paying?* Worked out from token counts, the crossover with the 1-hour duration sits around 1 paused turn in 30 on both models, and prices place other Claude models in the same range. The rule of thumb, 1 in 20, is deliberately more cautious. Sonnet 5.5 cost about the same either way at 1 in 20; by 1 in 10, the 5-minute setting was 54% more expensive.

*When is keep-alive cheapest?*

| Pause pattern | Choice | Keep-alive against the 1-hour duration |
| --- | --- | --- |
| Only 1 or 2 gaps in 20 last between 5 minutes and an hour, none past about half an hour | Keep-alive | 8% to 13% less on Opus 5.5, 8% to 16% less on Sonnet 5.5, at default effort |
| Every turn waits more than 5 minutes, few waits exceed an hour | 1-hour duration | A few percent more at 6-minute pauses, over 50% more at 45-minute pauses |

The keep-alive figures for these two models came from requests sent with `max_tokens: 1`. All results are directional, so confirm them on your own traffic.